**I've triple-checked the workspace ID and it's correct, but Claude Platform on AWS still answers 403. What else could it be?**

Look at IAM next. Claude Platform on AWS uses AWS IAM for access control, and a 403 can come from the principal, meaning the AWS identity making the call, lacking a required IAM action. Compare the principal's permissions with Anthropic's IAM actions reference for the platform.

The status code also narrows the search. A 403 shows that the request reached the server. That rules out a missing region or missing `workspace_id`, because either of those throws at client construction and no request goes out. The two causes to check for a 403 are a wrong `workspace_id` and a missing IAM action, and you have eliminated the first.